`refreshInterval` and `workspace.git_worktree` were both added for the Claude Code status line in version 2.1.97 (April 8, 2026). The `refreshInterval` setting re-ran the status line command every N seconds. The `workspace.git_worktree` field joined the JSON input that the status line receives, and it was set when the current directory was inside a linked git worktree. Version 2.1.98 (April 9, 2026) listed that field again among its additions.